**`user_id` on `extra_usage_spend_limit_created` is the admin, not the member**

*Q: Our dashboard reads `user_id` from the Claude Compliance API's spend-limit-created events to show which member got the limit. It keeps showing our admins instead. Bug?*

It isn't a bug; the field means something different from what your dashboard assumes. On the `extra_usage_spend_limit_created` activity returned by `GET /v1/compliance/activities`, `user_id` holds the tagged ID of the admin who performed the action. It does not identify the target member, meaning the person the usage credit spend limit applies to.

The field is deprecated as well. To find the target member, use `spend_limit_id`, the tagged ID of the spend limit on the same activity, and look the member up with that. Both fields are optional and may be null.